**Does `limit=20` cap my list of Message Batches?**

*Saw `client.messages.batches.list(limit=20)` in a teammate's Python code. We have far more than 20 batches, so isn't it silently dropping the rest?*

It isn't dropping them, provided the code iterates over the call. The list endpoint of Claude's Message Batches API covers all Message Batches in your Workspace and returns them in pages. When you loop over the result, the SDK requests further pages as they're needed, so the loop keeps going past the first page with no pagination logic from you.

```python
import anthropic

client = anthropic.Anthropic()

# Automatically fetches more pages as needed.
for message_batch in client.messages.batches.list(limit=20):
    print(message_batch)
```

Listing is also one way to look up a batch's `id` for polling.